**`TaskCreate` output in the TypeScript Agent SDK**

`TaskCreate` returns the created task as a `task` object with its assigned `id` and its `subject`. On Claude Code v2.1.317 or later the object also includes the `description` that Claude Code saved. To display a new task's description, read `task.description`, and use the streamed `tool_use` input when the field is absent. From Claude Code v2.1.268 (SDK v0.3.268), the tool is a default only on Claude Opus 4.7, Claude Sonnet 4.6, Claude Haiku 4.5 and earlier models, and other models need an opt-in.

```typescript
type TaskCreateOutput = {
  task: {
    id: string;
    subject: string;
    description?: string;
  };
};
```